**My Claude Agent SDK code assumes every `query()` call yields exactly one `result` message. Is that a safe assumption?**

It holds in the ordinary case, where the call finishes with a single `result`, but there are two exceptions.

The first is streaming input mode. There, a single `query()` call carries several user turns, and every turn emits a `result` message of its own.

The second occurs in single message input mode. If background work is still in progress after the final turn, for instance a background command or a subagent, it can add a further `result` message to the stream.

Write your message loop so that it can handle more than one `result`, in both the TypeScript and Python SDKs.